# Questions and answers: MCP elicitation cards and links in Claude Code

Elicitation lets a Model Context Protocol (MCP) server ask the user for input during a task, through fields (form mode) or a browser link (URL mode).

**My Claude Code cloud session is waiting on a server's request. Where do I respond?**
Look for a card at claude.ai/code or in the Desktop app's **Code** tab. A form-mode card is finished by filling in its fields and clicking **Submit**.

**The card offers a link. What is the order of steps?**
Click **Open link** first and complete the flow that it opens, such as a sign-in. Afterward, click **I’m done, continue** on the card.

**Can I refuse?**
Yes, with **Decline**. Claude resumes when the server responds.

**What if neither place shows a card?**
Then the request can't be answered there. The stop button ends the turn in your own session.

**Why does a URL-mode dialog in my terminal only let me decline?**
The link is too long. Claude Code gives the URL to your system's URL handler as a command-line argument, and that argument has a cap. Once the URL, escaped for the command line, exceeds the cap, declining is the only choice.

**How long is too long?**
About 8,000 characters when nothing needs escaping. Characters such as `&` and `%` each take four places, their own plus three escape characters, so a URL in which every third character is `%` hits the cap at roughly 4,000.